**Who adds `Mcp-Param-*` headers in the MCP Inspector**

`Mcp-Param-*` headers carry the values of tool arguments annotated with `x-mcp-header` (SEP-2243). On a modern (2026-07-28) connection, the MCP Inspector does this mirroring itself in all three of its clients: web, CLI and TUI. For the web client, the Inspector's Node backend adds the headers, because that backend issues the upstream request. The server therefore receives them even though the browser never sends them.